# Troubleshooting: a Claude Security scan stops or never runs

These entries cover the Claude Security plugin for Claude Code, in both its `claude-security` shell command and its GitHub Actions job.

**The command stops on Windows.** The plugin's sandbox runs only on Linux. Replace `--provider` and `--model-base-url` with `--no-sandbox`, as in `claude-security --no-sandbox --changes`. The scan then runs in auto mode with your user's access.

**The command doesn't work on macOS or WSL 2.** Neither is supported. Run the scan in a Claude Code session.

**The command stops because auto mode isn't available.** The shell command runs in Claude Code's auto mode and won't continue without it. When the cause is that your Claude Code model doesn't support auto mode, add `--model` with a model that does. Any other cause means scanning in a session.

**The command refuses your base URL.** When `/status` in Claude Code shows a base URL row, the sandboxed command needs that URL as well as the provider. For `Anthropic base URL`:

```bash
claude-security --provider anthropic --model-base-url https://models.example.com
```

If the URL is refused, switch to a session. Passing a base URL means your credential can go to that host, so for `Anthropic base URL` export a credential the host issued: `ANTHROPIC_AUTH_TOKEN` for a bearer token, or `ANTHROPIC_API_KEY` for an API key.

**A pull request passed without a scan.** With the sample workflow from the plugin's GitHub Actions guide, this happens in two cases. A draft pull request from a branch of your repository passes unscanned until you mark it ready for review. A pull request from Dependabot also passes with no scan, so review its changes yourself.